A federal program office runs a small training organization in its Claude for Government tenant alongside its working ones. Hollis, the tenant administrator, has been exporting everything and deleting the training rows in a spreadsheet before sending the monthly summary to leadership.

That cleanup step is unnecessary. The **Analytics** page in the tenant admin portal, which is in beta, has an **Organizations** list with a checkbox for each organization. Clearing a checkbox leaves that organization out of the figures on the page and out of the CSV files as well.

Hollis clears the box for the training organization, confirms the dates and the grouping, and clicks **Apply** to load those settings. The figures on screen and the files downloaded afterward then cover only the organizations still selected.